**Q: How do I attach one of my app's users to a Claude request in TypeScript? Someone mentioned "profiles", but I can't tell how they connect to a message call.**

The feature is called user profiles, and in the Claude API TypeScript SDK (`@anthropic-ai/sdk`) it is non-beta. Three methods manage profiles: `client.userProfiles.create(...)` makes one, `client.userProfiles.retrieve(id)` fetches one by its id, and `client.userProfiles.list()` lists them.

The link to a message call is the profile id. Take the id that the API returns for the profile and send it as `user_profile_id` on `client.messages.create`:

```typescript
// profileId holds the id returned by client.userProfiles.create(...)
const response = await client.messages.create({
  model: "claude-opus-5-6",
  max_tokens: 16000,
  user_profile_id: profileId,
  messages: [{ role: "user", content: "Suggest a name for my houseplant." }],
});
```